**Still refused right after saving the Console fix**

You corrected the app's settings in the Claude Console, repeated the code exchange, and it was refused again. Changes may need a few minutes to arrive at `auth.claude.com`, so pause and try the same code once more; the refusal hasn't consumed it. The limit is the code's 5-minute life, after which the customer has to approve anew. Causes beyond app setup or a service account that no longer exists go to Anthropic support or your account team. This is how `unauthorized_client` behaves in Claude Platform OAuth linked billing (beta).